"I passed `greenhouse-plan.pdf` to the delete call, so why is that not the right argument?" asks a developer on a garden-planning assistant. He has been thinking of the documents stored with Claude by their names.

Claude's Files API identifies a file by an ID that looks like `file_011CNha8iCJcU1wXNR6q4V8w`. In the Claude API TypeScript SDK, the three methods that act on a single file, `client.files.retrieveMetadata`, `client.files.delete` and `client.files.download`, each take that ID directly as a string argument. When only the name is known, `client.files.list()` supplies the link, since every item exposes its ID as `f.id`.

```typescript
for await (const f of client.files.list()) {
  if (f.filename === "greenhouse-plan.pdf") {
    await client.files.delete(f.id);
  }
}
```

This deletes every stored file with that name. It runs without a beta header on SDK 0.119.0 or later; Amazon Bedrock and Google Vertex AI lack the Files API.